Drafting an on-call runbook for a landscaping company's crew-dispatch assistant, a developer reaches the entry for leaked tunnel credentials and must decide who gets paged. The assistant reaches its MCP servers through an MCP tunnel in Claude Enterprise.

The leak response splits the work between two roles. An Owner, meaning someone with the Owner or Primary Owner role, opens the tunnel's page from **Organization settings > Tunnels** in claude.ai. There the Owner revokes the leaked token and later compares the certificates and tokens shown with what is expected.

The engineer who runs the tunnel stack lists the certificate authorities (CAs) that should be on the tunnel and hands that list to the Owner. Any step that doesn't name the Owner also belongs to the engineer. The runbook needs both people, with the Owner starting immediately.